**The two requests made by `get_forecast`**

`get_forecast`, in the Ruby version of the Model Context Protocol (MCP) weather server tutorial, calls the National Weather Service (NWS) twice. It first requests `/points/{latitude},{longitude}` and reads the forecast URL from `properties.forecast`, then it requests that URL. Coordinates are rounded to 4 decimal places because NWS redirects longer ones. `NWS_API_BASE` is `"https://api.weather.gov"`, and `make_nws_request` is the tutorial's helper that returns parsed JSON or `nil`. The error check between the two calls is left out here:

```ruby
points_data = make_nws_request(format("%s/points/%.4f,%.4f", NWS_API_BASE, latitude, longitude))
forecast_url = points_data.dig("properties", "forecast") if points_data.is_a?(Hash)

forecast_data = make_nws_request(forecast_url)
```